Kwame leads a small consultancy that does integration work for clinics. One of his developers is building an API, another is reshaping an old database export, and a third is writing checks for incoming clinical records. Each started from an empty file, and Kwame wants to know whether one tool in Claude Code could serve all three.

The FHIR Developer agent skill for Claude Code is designed for healthcare software developers and integrators with these needs: building FHIR-compliant REST APIs, converting healthcare data to FHIR format, or implementing clinical data validation without writing code from scratch. FHIR here means HL7 FHIR R4, a standard for healthcare data exchange, and the skill gives Claude Code specialized knowledge of it. Installing it in Claude Code takes two commands, `/plugin marketplace add anthropics/healthcare` and then `/plugin install fhir-developer@healthcare`.